Yuki supports a team of data engineers who use Claude Desktop. They asked her to configure one status line for everybody, driven by a small program that the team already maintains, so that it arrives with the rest of the company's managed settings.

The managed configuration key for this is `sessionStatusLine` (Status line), which Claude Desktop v4.4212.0 added on 2026-10-29. Its type is object, not string, so the program goes in a `command` member. With device management (MDM), Yuki deploys it by plist or registry under the name `sessionStatusLine`. In a local file or a bootstrap remote configuration, it belongs under `appearance`:

```json
{
  "appearance": {
    "sessionStatusLine": {
      "command": "/opt/tools/team-status"
    }
  }
}
```

The path shown here stands in for her team's own program.